**Why a saved server list differs from what was typed**

Kenji keeps his team's MCP server list in version control. After editing one server in the MCP Inspector's web client, he finds that lines he wrote by hand have vanished and a word has changed. He suspects corruption.

Nothing is broken. When the Inspector writes a catalog file (its writable server list) back, it omits fields that equal their default, which keeps diffs minimal. Kenji had written:

```json
{ "type": "http", "url": "https://api.example.com/mcp", "protocolEra": "legacy" }
```

`legacy` is the default for `protocolEra`, so that field is dropped. `"type": "http"` is accepted as an alias and written back in the long form:

```json
{ "type": "streamable-http", "url": "https://api.example.com/mcp" }
```

Both entries mean the same thing. A file passed with `--config` instead of `--catalog` is never written, so it keeps its original text.